# Troubleshooting: a cloud session reports "3 of 13 tools available" for an MCP server

**Symptom.** In a Claude Code cloud session, an MCP (Model Context Protocol) server shows a count such as `3 of 13 tools available`.

**What it means.** Claude can use only three of the server's thirteen tools in that session. The remaining ten are out of its reach.

Tool counts appear in the `/mcp` panel, which prints a number beside every connected server. The same panel flags a different problem as well: a server that advertises the tools capability but exposes no tools.

**Causes to check.** The three below are worth ruling out, though other causes exist.

1. *A deny rule in the repository.* Open the repository's `.claude/settings.json` and look for a deny rule that names the missing tool or the whole server it belongs to. If your cloud session reads that file, removing the rule is the fix.
2. *A name that is too long.* A tool whose full name runs past 128 characters can be among the unavailable ones. Count the characters of the full name for each missing tool.
3. *A tool meant for the server's own interface.* Some servers list a tool for their own interface and not for Claude. If you maintain the server, add `model` to that tool's `_meta.ui.visibility` to hand the tool to Claude. If someone else maintains it, you have nothing to fix.

A partial count is therefore not always a fault. When the third cause applies and the server belongs to someone else, the lower number reflects how the server lists its tools.